**Hi all! I run a tabletop game helper where every call to Claude carries the same long rulebook, and only the short request at the end is small. Paying for that rulebook again and again feels silly. What should I reach for?**

Prompt caching is the Claude API cost strategy for exactly this shape: many requests sharing the same context. A typical case is about 50KB of document text passed as the `system` prompt with a short user message such as "Summarize the key points". In the TypeScript SDK, put the rulebook in `system` and add a top-level `cache_control`. The first request is billed at full cost, and later ones pay less for the cached portion.

```typescript
const response = await client.messages.create({
  model: "claude-opus-5-6",
  max_tokens: 16000,
  cache_control: { type: "ephemeral" },
  system: rulebookText,
  messages: [{ role: "user", content: "Summarize the key points" }],
});
```